Back from lunch, Owen, a data engineer, sees `2h` beside a background Claude Code task that is asking him a question. He worries that the pipeline fix has been stalled on his answer for two hours.

The number he is reading measures something else. In agent view, the research-preview list of background sessions opened with `claude agents`, the age at the right edge of a row counts from when the session started. To learn how long the session has been waiting on him, Owen selects the row and presses `Space` to open the peek panel, a preview of the session inside the list. For a session that's waiting on him, a line appears below any linked pull requests:

```text
waiting 3m
```

Here the session began two hours ago but has needed him for only three minutes.